**`claude-science url`**

On Linux, `claude-science url` prints a fresh local URL for the Claude Science desktop app, the standalone app that has closed now that Claude Science is in Claude.

```bash
claude-science url
```

It helps when the app starts but no browser tab appears. Copying the URL that the app already printed into a browser on the same machine also works. The matching fix on macOS, when nothing opens, is to click **Claude Science** in the Dock or open it from the **Applications** folder.